**Background security scanning in Claude Code with no daily commands**

Every code change gets a background security scan, and every prompt carries secure coding guidance to Claude, without the user typing extra commands in everyday work. This automatic operation begins only after setup, in which the user configures the tool and authenticates their account with `/semgrep-plugin:setup_semgrep_plugin`. The Claude Code plugin that works this way is Semgrep, found in the claude.com plugin marketplace.